**Q: A colleague told me the CLA for the claude-for-financial-advisors repo is a one-time thing done through a PR comment. Is that correct?**

Your colleague is right. The first time you open a pull request on Anthropic's anthropics/claude-for-financial-advisors repository, the CLA Assistant bot comments with a link to CLA.md and asks you to confirm. You reply with this exact sentence:

```
I have read the CLA Document and I hereby sign the CLA
```

That reply makes the check pass, and you only need to do it once. Signing does not guarantee a review, because the repository is a reference implementation that is not actively maintained or monitored, and pull requests may not receive a response.